**Q: I ran the S&P Global tear-sheet skill and `/tmp/tear-sheet/` has fewer than the ten files the skill lists. Did something break?**

Probably not, provided the absent files don't apply to the audience you chose. The skill, in anthropics/financial-services, does not require every intermediate data file for every tear sheet type. Its audience reference files define which query steps apply, and files not relevant to the current audience need not be created. For example, `consensus.csv` is used only for Equity Research, so a Corp Dev run can go without it. A file that is expected for the current audience is a different case: if it is missing or empty, the verification in Step 3c prints a warning and the run continues.